**`bedrock-runtime` model coverage for async compaction**

`bedrock-runtime`, listed as Amazon Bedrock (bedrock-runtime), supports the background compaction beta through InvokeModel. The feature summarizes earlier messages while new turns are still being added. Its models:

- Claude Fable 5.2, Fable 5.1, Fable 5
- Claude Mythos 5.2, Mythos 5.1
- Claude Opus 5.6, Opus 5.5, Opus 5, Opus 4.8, Opus 4.7, Opus 4.6
- Claude Sonnet 5.6, Sonnet 5.5, Sonnet 5, Sonnet 4.6
- Claude Haiku 5.5

Claude Mythos 5 does not appear on this list.